A charity's donor newsletter tool is moving from PHP to Ruby, and both versions draft copy with Claude in Microsoft Foundry. The developer is writing the Dockerfile for the Ruby version and wants to avoid a container that builds but cannot sign in.

The PHP version installs Anthropic's PHP SDK together with Guzzle:

```bash
composer require "anthropic-ai/sdk" "guzzlehttp/guzzle:^7"
```

The Ruby version needs Anthropic's Ruby SDK:

```bash
bundle add anthropic
```

Authentication is the part to watch. To use Microsoft Entra ID from Ruby, the developer passes the client a token provider, which supplies the client's tokens. The example provider that Anthropic gives for Ruby obtains its tokens from the Azure CLI, so the Azure CLI must be installed wherever that provider runs. For this tool, that means adding it to the container image.